The clinical-trial-protocol skill, which generates protocols for medical devices or drugs and lives in the anthropics/healthcare GitHub repository, names an FDA Pre-Submission meeting among the requirements before a clinical study proceeds. According to the skill, the form of that meeting depends on the intervention type: it is a Q-Submission for devices and a Pre-IND for drugs. The skill also states that its generated protocol does not substitute for this meeting.